**Q: Which number matters most when judging Claude Code spend on Google Cloud? Price per token?**

Cost per task. Anthropic's article "Manage costs and demonstrate ROI for Claude Code on Google Cloud", published on October 27, 2026, says that price per token doesn't give the full picture and calls cost per task the most important metric. A Claude Code bill depends on how many tokens tasks consume as well as on the models that handle them, so the per-token price covers only part of it. According to the article, cost per task can be monitored and analyzed by tracking usage, the second lever in its control, track and prove framework.